After a commerce agent in anthropics/commerce-agents calls a presentation tool, the enriched payload goes only to the host that renders it. What comes back to the model is the executor's `displayed_text` plus whatever notes the component's enrich hook wrote. The enrichment of the validated call and the emission of the `ui` event happen in a single place for all components: the runner `run_presentation` in `commerce_common/presentation.py`.